A developer building an on-call assistant for an infrastructure team prepends a short progress note to the model's standing instructions on every request. Prompt caching is on, yet the bill went up and nothing is being reused.

The note is the cause. On the Claude API, the cache matches on the prompt's prefix, so a line that changes at the front of the system prompt leaves no earlier prefix to read. Anthropic measured this on a 20-issue triage job with Claude Sonnet 5 and the 5-minute cache. With a 25-token status line at the front of the system prompt, a run averaged $4.24 USD and read nothing from the cache, which is more than the same job cost with caching off. The fix is to move the line to the end of the newest user turn, after the last cache breakpoint.